# Briefing for product counsel: reading a Launch Radar memo

**What it is.** Launch Radar is a managed-agent template from Anthropic's claude-for-legal GitHub repository. It checks a product team's Jira, Linear or Asana tracker for launches likely to need legal review in the next few weeks, triages each one against the product counsel's risk calibration, and writes a weekly memo, saved by default as `./out/launch-radar-<date>.md`.

**Who decides.** You do. The template's README states that the agent does not replace the product counsel. Its job ends at triage, and reviewing, flagging and deciding stay with a lawyer. Treat every "needs review" entry as, in the README's words, "a lead, not a verdict."

**What you can check.** Each launch in the memo is cited back to its tracker URL, so the ticket behind an entry can be opened and read. Those tickets are untrusted input. A product manager can put anything in a title or description, an attacker can file a ticket, and the triage routes on content without vouching for it.

**When a radar entry is not enough.** The template includes a handoff path to the full `launch-review` skill. For a launch that needs a full legal review memo, the orchestrator emits a `handoff_request` and the skill runs in a fresh session.

**What else comes with it.** Besides the cited memo and the handoff, the template provides a working manifest and a security-tiered pipeline, which makes four deliverables in all. In that pipeline the orchestrator holds no Write and never parses raw ticket bodies itself.